SPIFFE ID paths follow conventions set by the operator, so there is no fixed layout to assume when writing an Anthropic federation rule for the Claude API. The rule's `subject_prefix` should reflect the scheme in your registration entries. Two schemes are common:

- `spiffe://<trust-domain>/ns/<namespace>/sa/<service-account>`, which the `ClusterSPIFFEID` resource in spire-controller-manager emits by default.
- `spiffe://<trust-domain>/host/<hostname>/<service>`, used for VM and bare-metal workloads.